**Does my handler need a branch for API time limits?**

The answer depends on whether the application's Claude Messages API requests enable Resumable Messages, which are in beta. Without that feature, no response reports a server timeout as its stop reason. With it, the handler needs the branch, and the branch should allow for a response that offers no token: any `stop_details.resumption.type` other than `available` is covered by "The response has no token" in Resumable Messages troubleshooting. The value to match in `stop_reason` for this branch is `server_timeout`.